A `subagent_retry` indicator in the TypeScript Agent SDK (v0.3.214 or later) shows that a subagent is waiting out an API error backoff, and two events end it. One is a later `tool_progress` message for the same `parent_tool_use_id` that has neither `subagent_retry` nor `heartbeat: true`. The other is the tool's result message. A heartbeat frame reports liveness only, so the indicator stays. The counters are no basis for clearing, since `attempt` can exceed `max_retries` under persistent retry.

```typescript
if (message.type === "tool_progress") {
  if (message.subagent_retry) {
    retries.set(message.parent_tool_use_id, message.subagent_retry);
  } else if (!message.heartbeat) {
    retries.delete(message.parent_tool_use_id);
  }
}
```